Before signing with a sandbox vendor, Ingrid, a platform engineer at a language-tutoring company, writes a checklist. Her Claude Agent SDK tutor sleeps between lessons and must continue the conversation when a learner comes back days later.

Storage belongs on that list: does the provider offer durable volumes, or only ephemeral disk? Her tutor follows the hybrid session pattern, in which ephemeral containers spin down when idle and reload the session on startup. That pattern needs durable storage somewhere, either in the sandbox or alongside it. A vendor with only ephemeral disk remains workable if Ingrid supplies durable storage next to the sandbox.

Networking is another question to ask when choosing a sandbox provider for the Agent SDK. For regulated environments, check whether the provider supports custom egress rules, outbound proxies, and private VPC peering.